**Head to head, same effort setting: Fable 5.1 or Fable 5.2 for sweeping a large codebase for defects?**

Claude Fable 5.2, on both score and price, in Anthropic's internal defect-search benchmark. With each model working alone on Claude Managed Agents, Claude Fable 5.2 led Claude Fable 5.1 in mean F1 by 3.6 points at `low` effort, 3.8 points at `medium`, and 6.1 points at `high`. Its runs also cost 32%, 37%, and 21% less at those same levels. At `high`, for example, that was 0.909 for $563 USD per run against 0.847 for $716 USD. These figures cover one benchmark of about 22 million tokens of Python source, and Claude Fable 5.2 was measured before its release, on November 3 to 4, 2026.